**`ssh.exe` and `ssh-keygen.exe` in application control**

`ssh.exe` and `ssh-keygen.exe` are the two OpenSSH programs that a Windows application control policy must allow for Claude Desktop's SSH remote sessions with the OpenSSH client. The `ssh.exe` to allow is the one that the version check found, whether on the `PATH`, in `%SystemRoot%\System32\OpenSSH`, in `%ProgramFiles%\OpenSSH`, or at `sshClientPath`. The `ssh-keygen.exe` to allow is the one beside it in the same folder.